Three tools are all that the rule-listing command of the hookify plugin is allowed to use: Glob, Read and Skill. They line up with its steps, which are loading a skill about the rule format, finding rule files with Glob and opening them with Read. The limit is set by the frontmatter line `allowed-tools: ["Glob", "Read", "Skill"]`, next to the description "List all configured hookify rules". Both fields belong to `/hookify:list` in Anthropic's claude-plugins-official GitHub repository.